`PATCH https://api.zoom.us/v2/meetings/{meetingId}` updates an existing Zoom meeting, according to the rest-api skill of the Zoom plugin for Claude. A successful call answers with status 204 No Content. Since there is no JSON body to parse on success, the skill's Node.js function `updateMeeting` ends by comparing the status code and returning the result:

```javascript
// PATCH returns 204 No Content on success
return response.status === 204;
```